**Truncation in memory `view`**

`view`, the read command of the Claude API memory tool, is described to Claude as truncating the text view of any file longer than 16,000 characters. That statement is part of the tool description that Claude 4 and later models have for `memory_20250818`. The consequence for your client-side handler is additional traffic on long files: after an initial read, expect further `view` calls that carry `view_range`, the optional line-range field, such as `[start_line, end_line]` or `[start_line, -1]`.